Which session went idle, and in which organization and workspace? When Claude Managed Agents posts a session webhook like `session.status_idled` to an endpoint, the answers are nested one level below the top of the JSON payload. The session appears as `session_id`, with a value like `session_01XYZ...`. The organization appears as `organization_id` (`8a3d2f1e-...`) and the workspace as `workspace_id` (`c7b0e4d9-...`). Beside them are `type`, which gives the event kind, and the deprecated generic `id`. The object that groups these five fields is called `data`.